A job that needs a GPU, handles very large files, or is simply big calls for a connected server or cluster in Claude Science (beta). The connected machine can also be your own: link a Linux computer or an Apple silicon Mac as you would a server, and Claude uses large files in place and can draw on the machine's GPU. GPU use on a Mac takes extra setup. Windows users connect to WSL, the Windows Subsystem for Linux. Some Team and Enterprise organizations can't connect machines yet.